**Handing a setup token to Claude Code on each platform**

Once `claude setup-token` has printed a token, Claude Code still needs to receive it through the environment. A Windows CMD prompt uses `set`:

```batch
set CLAUDE_CODE_OAUTH_TOKEN=your-token
```

In Windows PowerShell you assign to `$env:` and quote the value:

```powershell
$env:CLAUDE_CODE_OAUTH_TOKEN = "your-token"
```

On WSL, Linux or macOS the command is `export`:

```bash
export CLAUDE_CODE_OAUTH_TOKEN=your-token
```

All three forms define the same variable, `CLAUDE_CODE_OAUTH_TOKEN`, which Claude Code ignores when started with `--bare`.